**The `claude_chat_id` field of generated file metadata**

`claude_chat_id` appears in the Claude Compliance API response from `GET /v1/compliance/apps/chats/generated-files/{claude_gen_file_id}` and gives the chat that the generated file belongs to. A generated file is one that the assistant created via tool use. The field is a string or null, with two special cases. When several chats use the file, it holds one of them. When no chat is recorded for the file, it is null.